**`apiKeyHelper` when the Python Agent SDK resumes from a session store**

`apiKeyHelper` set in your user `settings.json` doesn't authenticate a Python Claude Agent SDK run that resumes from a `SessionStore`, the adapter that mirrors transcripts to external storage; the run fails with `Not logged in`. The Python SDK copies only credentials and `.claude.json` into the temporary config directory it uses for the resume. An `apiKeyHelper` in managed or project settings still works, because Claude Code reads those files from locations that `CLAUDE_CONFIG_DIR` doesn't affect.